A score just over the required quality is not yet a success, and one just under it is not yet a failure, as long as the gap is within the noise. For a Claude API workload, a configuration of model, effort and thinking that lands this close is run again on the eval before any verdict. Should the second look leave it inside the noise too, it is reported as undecided. This even treatment is why the quality bar test of a measured latency search is said to cut both ways.